**Why several reads and searches arrive together**

Ask one of Claude's latest models to learn an unfamiliar codebase, and it may request a configuration file, a module and its tests all in one go, because reading them together gathers context more quickly. Give it a research question, and several exploratory searches can go out side by side. Both patterns appear even when the prompt says nothing about them. What the calls have in common is independence: no call waits on the output of another. Anthropic's name for this behavior is parallel tool calling.